A neighborhood bakery has handsome printed cards and a window poster but no website. The owner's nephew, who knows a little about computers, has been asked to put something online that looks like it comes from the same shop.

Claude can extend a print brand to digital: it can digitize existing print materials and develop new digital content. In the chat where the print pieces were designed, the nephew asks Claude to create an HTML page that matches their aesthetic, naming the visual effects to carry over and the sections to include, such as a hero section with the logo, a menu with prices, and location and hours. He finishes with "Then walk me through how to deploy it on Netlify or GitHub Pages," so that Claude also guides him through getting the page online.